# Troubleshooting: Claude Code says the organization sign-in has ended

**Applies to:** Claude Code in the terminal or VS Code, signed in to an organization that is managed from the Enterprise Admin Console.

**Symptom:** Claude Code exits after printing text that begins `Claude Code didn't start because your organization sign-in has ended`. On version 2.1.336 the opening words are `Claude Code did not start because your sign-in to your organization has ended`.

**Cause:** Organization sign-ins last up to about a month, and this one has run out. Retrying doesn't clear the error. It returns at each start until you sign in to the organization again, use your own account, or sign out. You see only the first option if your computer's managed settings set `enforceAnthropicSignIn`.

**Fix:**

1. Run `claude auth login` in a terminal and select your organization. In VS Code, click **Sign in again** in the chat tab and select your organization. Use the terminal if that button isn't there.
2. Restore your provider sign-in. When the organization sign-in ended, Claude Code also removed your sign-in to the gateway or Amazon Bedrock proxy, or your in-app Google, Workforce Identity, or Entra ID sign-in. Run `/login` inside Claude Code to get it back.
3. If you work in VS Code and that second sign-in goes through your identity provider, Google, or Microsoft Entra ID, replace step 2 with this terminal command:

```bash
claude auth login --organization-gateway
```

**If the error appeared once and then went away:** check your Claude Code version. Releases before 2.1.336 refuse no more than one start. After that, they can launch without your organization's connection, which is the provider or gateway that the console's **Connection** page names. A successful launch on those versions doesn't show that you're signed in again.